**Q: Install command so `from mcp.server.fastmcp import FastMCP` works?**

Pin the MCP Python SDK to a release below version 2. With uv:

```bash
uv add "mcp[cli]<2"
```

With pip, the equivalent pin is:

```bash
pip install "mcp[cli]<2"
```

The pin is needed because `from mcp.server.fastmcp import FastMCP` is an import for version 1 of the SDK. Version 2 renamed FastMCP, and the same line fails on it. Both commands install the `mcp` package with `[cli]` and apply the same `<2` limit, so pick whichever matches the tool that manages your project.